A developer at a property-management company previously ran a maintenance-scheduling agent through the Claude API. She is now setting it up through Claude Platform on AWS, and her old deployment checklist has a line for supplying the worker's key. She wants to know whether that line still describes how the worker signs in.

It no longer does. In Claude Managed Agents (beta), a self-hosted worker normally uses the environment service key, `ANTHROPIC_ENVIRONMENT_KEY`, to poll the environment's work queue and submit results to sessions. When Managed Agents is used through a cloud platform, the worker authenticates with that platform's credentials instead.

Her checklist should cover the cloud platform's credentials in place of the service key. It also needs one placement rule that applies on every cloud platform: tool calls run where they can't reach the worker's cloud credentials or the cloud metadata server.